**Q: A teammate told me the PR Review Toolkit's review sorts findings by how urgent they are and even notes what we did well. Is she right?**

She is. Once the review agents have completed, the `/pr-review-toolkit:review-pr` command tells Claude to aggregate their results into four groups. Critical Issues are those that must be fixed before merge. Important Issues should be fixed. Suggestions are nice to have. The fourth group, Positive Observations, records what's good in the pull request.